**Everyday development work that passes without a block**

Much routine work needs no special configuration. Claude can change files in your working directory, install packages your manifests or lock files declare, make read-only HTTP requests, and read `.env` to send a credential to the API it matches. It can remove precisely the jobs it created earlier in that session, and handle security code, configs, and threat models when your task calls for it. Cooperating agents in one multi-agent session may message each other, and Claude in Chrome may open localhost, a trusted internal domain, or a URL you named. All are default allowances of the classifier behind Claude Code's auto permission mode.